Marisa is writing a Windows bot for a property management firm's tenant meetings. It has to post a notice in chat, and she needs to say what the notice reads and who receives it.

The Windows Meeting SDK chat example in the partner-built Zoom plugin, part of Anthropic's knowledge-work-plugins GitHub repository, covers this with four setters on `IChatMsgInfoBuilder`, the object that assembles a chat message. `SetContent(const zchar_t*)` sets the text. `SetReceiver(unsigned int)` sets the recipient, where 0 means everyone. `SetMessageType(SDKChatMessageType)` sets the type: all, individual or waiting room. `SetThreadId(const zchar_t*)` sets the thread ID when the message is a reply.

Her notice starts no reply, so three calls are enough, using a builder from the chat controller:

```cpp
IChatMsgInfoBuilder* builder = g_chatController->GetChatMessageBuilder();
builder->SetContent(L"The parking vote starts now");
builder->SetReceiver(0);  // 0 = everyone
builder->SetMessageType(SDKChatMessageType_To_All);
```